Most installs of the buddy app bundle for M5Stack devices find it in the repo's own `buddy/device/` directory, the second of four places searched. Only the `$M5_BUDDY_DIR` environment variable comes earlier, and whenever it is set it takes priority. After the repo directory, the search tries `~/Downloads/m5stack/buddy/device` and finally `~/Desktop/m5stack/buddy/device`. This lookup runs when `--src buddy` is passed to `install_apps.py`, a script of the m5-onboard skill in the cwc-makers plugin:

```
install_apps.py --src buddy
```